Nine Google Analytics tools appear in the tool list of one search engine optimization (SEO) plugin for Claude. Two are named for organic views: `get_google_analytics_organic_overview` and `get_google_analytics_organic_landing_pages`. The other seven are `get_google_analytics_audience_breakdown`, `get_google_analytics_traffic_acquisition`, `get_google_analytics_page_performance`, `get_google_analytics_site_search`, `get_google_analytics_key_events`, `get_google_analytics_ecommerce_performance` and `get_google_analytics_measurement_health`. The plugin that provides this set is OpenSEO, which has a listing in the Claude marketplace on claude.com.